**Manual upload and repository syncing**

Manual upload and repository syncing are the two ways to fill a plugin marketplace that a Claude Team or Enterprise organization creates for itself. With manual upload, an admin adds individual plugin ZIP files through the admin UI, which suits quick iteration, one-off tools, or teams that don't keep plugins in Git. With repository syncing, Claude pulls plugins from a connected private GitHub or GitLab repository, which suits several developers collaborating or version-controlled updates. The two can run side by side as separate marketplaces.